**`max_tokens` includes thinking**

`max_tokens` in the Claude Messages API limits thinking tokens as well as the visible reply. The Java and PHP SDKs spell it `maxTokens`, and the C# and Go SDKs use `MaxTokens`. A model that thinks, such as `claude-opus-5-6`, needs room like `max_tokens=1024` even for a one-letter answer, where `1` would be too small. If a reply fails your check and `stop_reason` is `max_tokens`, a `text` block might be absent. Increase the value and resend the request.